A freelance developer, Ingrid, copied the code for her client's live chat button to build a "book a call back" button, changed one word, and wondered whether the identifier she was passing was still the right one.

It was not. The Zoom plugin's Contact Center iOS patterns configure every channel with a `ZoomCCItem()`, and its `sdkType` picks the channel: `.chat`, `.video` or `.scheduledCallback`. The identifier differs by channel. Chat and video items carry an `entryId`, but the scheduled callback item carries an `apiKey` in its place.

```swift
let item = ZoomCCItem()
item.sdkType = .chat
item.entryId = chatEntryId
```

```swift
let item = ZoomCCItem()
item.sdkType = .scheduledCallback
item.apiKey = callbackApiKey
```

For her booking button on the Zoom Contact Center iOS SDK, Ingrid needs the second form. A video button would follow the first, with `.video` and `videoEntryId`.